**I'm new to this. After my Claude batch finishes, do I need to grab the output right away, or does it stick around for a while?**

You have time, but not unlimited time. Results from the Claude Message Batches API, which processes Messages API requests asynchronously, are available for 29 days. Note where the count begins: it runs from the batch's creation, not from the moment processing ends or from your first download. Since a batch can take up to 24 hours, as much as a day of that window may be gone by the time it finishes. If you will need the responses beyond those 29 days, fetch them and save them in your own storage.